Dust supplies the orchestration, trust and enterprise infrastructure around models like Claude. Its components are an LLM picker for choosing a model, a retrieval pipeline connecting more than 100 data sources, a framework for delegating work across sub-agents and a no-code agent builder. An automatic router was described as coming soon when Anthropic's case study was written. For governance, Dust uses permission-aware retrieval, role-based access and audit logs, which keep each agent within the data and tools its user is cleared for.